**Q: Claude Enterprise seats: which tier do our developers need for Claude Code?**

There's no tier to choose. The Claude Enterprise plan uses a single seat type, and that seat gives each user access to Claude on web, desktop, and mobile, plus Claude Code and Cowork. It is priced per user per month and billed annually. The seat fee covers access only, so usage is billed separately at standard API rates. Price and plans are subject to change at Anthropic's discretion. If your organization currently has Chat and Chat + Claude Code seats, or Standard and Premium seats, plan-specific information applies to you instead.